`ccr_agent_proxy_destination_created` (schema name `CcrAgentProxyDestinationCreated`) is a Compliance API activity type returned by `GET /v1/compliance/activities`. It records that a destination was created for the Claude Code agent proxy. A destination is a server to which a rule can send a session's allowed outbound requests in place of the host that each request names. The activity identifies the new destination in `destination_id` (for example "apd_01HX...") and its agent proxy profile in `profile_id` (for example "capp_01HX...").